Size limits do not separate Claude Opus 4.7 from the current Claude lineup, because each of these five models offers 1M tokens of context and 128K tokens of synchronous Messages API output. Base price per million input / output tokens does separate them. Prices start from $0.10 / $0.50 for Claude Haiku 5.5, then reach $2 / $10 for Claude Sonnet 5.6 and $4 / $20 for Claude Opus 5.6. The legacy Claude Opus 4.7 costs $5 / $25, and $8 / $40 is the price of Claude Fable 5.2.